Clio, Anthropic's privacy-preserving analysis system, automatically anonymizes and aggregates information when it is used for research purposes or to analyze how Anthropic's products are used in aggregate. In those uses, it extracts only general patterns and trends and omits private or sensitive details. This description does not cover the different version of Clio used to improve safety systems, whose results can be linked back to individual accounts.